Connector options for unsupported systems are dealt with a single time, for all systems at once, in Step 12 of setup. Earlier, when a user first names such a system, Claude is told only to take the name and explain that the data will run on exports for now. Searching, listing setup steps and bringing up `custom-connector` are all ruled out at that stage. The arrangement is set by the `onboarding` skill in the Claude for Manufacturing plugin.